A secondary-school physics teacher finishes a planning session and wants three things kept for next time: his lessons last fifty minutes, he teaches in metric units, and he likes worksheets with an answer key. A week later his timetable changes and the first note is wrong.

The Configure Memory plugin for Claude covers both moments. He can tell Claude to remember a single thing, or a few things at once, and Claude saves them to his Configure profile, the memory that goes with him between AI assistants. When he changes his mind about the lesson length, he can ask Claude to remove that note, and Claude can delete a memory it saved. For anything else in the profile, he can see, edit or delete entries himself at configure.dev.